While debugging a payment integration, Kwame pasted a log into Claude Code that happened to include a test API key. A teammate mentioned that Claude Code now reports something about keys, and Kwame wants to know what exactly that is.

Claude Code 2.1.359 (January 5, 2027) added a count of API keys and private keys to its usage metrics. The metric records how many keys of each kind are in prompts and in what Claude reads. It never includes the keys themselves, so Kwame's test key would add to a number and its value would not be in the metrics. The stated purpose is to learn how keys could be hidden from Claude without breaking people's work.

Anyone who prefers not to take part opts out with this variable:

```
DISABLE_TELEMETRY=1
```